**Routing each test case to the right validator**

A prompt evaluation dataset for Claude can mix JSON, Python, and regex tasks, and each output has to reach the validator for its own format. The test case's `format` value decides: `"json"` goes to `validate_json`, `"python"` goes to `validate_python`, and any remaining value falls through to `validate_regex`. The Python function that makes this choice in code-based grading is `grade_syntax`.

```python
import ast
import json
import re

def validate_json(text):
    try:
        json.loads(text.strip())
        return 10
    except json.JSONDecodeError:
        return 0

def validate_python(text):
    try:
        ast.parse(text.strip())
        return 10
    except SyntaxError:
        return 0

def validate_regex(text):
    try:
        re.compile(text.strip())
        return 10
    except re.error:
        return 0

def grade_syntax(output, test_case):
    if test_case["format"] == "json":
        return validate_json(output)
    if test_case["format"] == "python":
        return validate_python(output)
    return validate_regex(output)
```